**How to add a helper to the Anthropic TypeScript SDK**

In the CLAUDE.md guide of the anthropic-sdk-typescript repository, a helper is hand-written public code built on the generated client. These steps apply the guide's rules to writing one.

1. **Decide what becomes public.** A user can import anything outside `src/internal/` and `src/lib/internal/`, because the package's `exports` map exposes every other module. All of that counts as public, documented or not. Start new code unexported or in `src/internal/`, and make it public on purpose.

2. **Attach it to its resource.** A helper that makes requests hangs off the resource it belongs to.

3. **Align behavior with the other SDKs.** Match their helper and option names, defaults, wire values, retry rules, credential precedence, and environment variables. Take structure, naming style, and API shape from TypeScript itself. If the helper diverges, say so in the PR description and not in a code comment.

4. **Look for copies.** Much of the hand-written logic exists more than once, for example once for each way to send the same request. A fix to one copy goes to the others in the same PR. Sharing the logic through an internal helper beats keeping copies in step.

5. **Protect what is immutable.** If the helper presents something as immutable, don't hand out a reference that lets the caller change it.

6. **Write an example.** A new public helper usually comes with one. It is a runnable program against a real backend, uses only the public API, reads credentials and configuration from the environment, and contains no debug output or workarounds.